Months after a decision, a health plan's attorney may be asked why it was made. He wants to know whether AI-assisted reviews leave enough behind to reconstruct the reasoning.

The Prior Authorization Review skill in Anthropic's anthropics/healthcare GitHub repository asks for that record. Its Decision & Notification subskill tells Claude to keep a complete audit trail and to "Document everything for defensibility". Specifically, Claude is not to skip documenting the decision rationale, is to include policy references, and is to document confidence and quality metrics.

The final decision record, `waypoints/decision.json`, has fields for this, including:

```json
"rationale": {
  "summary": "...",
  "supporting_facts": ["...", "..."],
  "policy_basis": "..."
},
```

Its `audit` block adds `reviewed_by`, `review_date`, `turnaround_hours`, `confidence` (HIGH/MEDIUM/LOW) and `auto_approved`. The attorney can open that file to see the reasoning, the policy behind it and the confidence recorded at the time.